# Decision guide: 1M or 200K context for Claude Code on Google Cloud's Agent Platform

The context window that Claude Code gets on Google Cloud's Agent Platform (formerly Vertex AI) depends on the model, on one environment variable and on the Claude Code version.

| Model | 1M token window |
| :- | :- |
| Fable models | Default |
| Sonnet 5 and later | Default |
| Haiku 5.5 | Default |
| Opus 4.7 and later | Default |
| Opus 4.6 | Select the `[1m]` variant |
| Sonnet 4.6 | Select the `[1m]` variant |

**You want 1M and run a model marked "Default".** Do nothing. The plain model ID is enough, and no `[1m]` suffix is needed.

**You want 200K on one of those models.** Set the opt-out variable:

```bash
export CLAUDE_CODE_DISABLE_1M_CONTEXT=1
```

**You want 1M on Opus 4.6 or Sonnet 4.6, and you use the setup wizard.** The wizard offers a 1M context option when it pins either model, so choose it there.

**You want 1M on Opus 4.6 or Sonnet 4.6, and you pin by hand.** A pin is an `ANTHROPIC_DEFAULT_*_MODEL` variable set to a specific Agent Platform model ID. Append `[1m]` to that ID:

```bash
export ANTHROPIC_DEFAULT_SONNET_MODEL='claude-sonnet-4-6[1m]'
```

**You run a Claude Code release older than v2.1.287.** The table doesn't fully describe those releases. Before v2.1.287, the Fable models and Opus 4.7 and later ran with a 200K window by default on Agent Platform, and they reached the 1M window through a `[1m]` suffix.